One team at a game studio spent far more on Claude Code than the others last month, and the IT manager learned of it only when the invoice arrived. He wants limits set in advance and one place to decide which models people may use. The on-demand webinar "How to control costs and show ROI for Claude Code on Google Cloud" covers best practices for controlling AI costs. These include spend caps, meaning upper limits on spending, at three levels: by user, by team and by organization. They also include model access rules that are enforced centrally. In the webinar, the presenters configure the Claude apps gateway on Google Cloud to govern spend and access.